Benchmarking before adding an advisor means sweeping effort and pricing the stronger Claude model alone. An advisor is a frontier model that a cheaper executor model consults on hard decisions. On Anthropic's coding benchmark, the flagship pairing landed about on the executor model's own effort curve, the plot of score against cost across effort settings. The advisor bought roughly what more effort did, so those simpler options should be measured first.